If a Model Context Protocol (MCP) client on specification 2026-07-28 receives a result labeled with a type string it does not recognize, the required handling is to consider that value invalid. Which strings are supported depends on two inputs: the values in the core protocol (`"complete"` and `"input_required"`) and any extra values contributed by supported extensions advertised through capabilities. Together these MUST form the set of supported `ResultType` values for the `resultType` field.